For a school timetable planner, an agent turns room lists and teacher availability into a finished schedule file. The developer's plan was to have the agent print the schedule in chat and rebuild the file from that text.

Claude Managed Agents (beta) has a direct route in Anthropic's cloud sandboxes. Files that the agent writes to `/mnt/session/outputs/` during a session are captured automatically by the Files API, and the application can list and download them afterwards. The agent needs no upload step of its own.

The developer tells the agent to save the schedule as `/mnt/session/outputs/timetable.csv`. After the turn completes, the app calls `client.beta.files.list` in the TypeScript SDK with `scope_id: session.id` and `betas: ["managed-agents-2026-04-01"]`, then `client.beta.files.download`.

Combined with uploads, this forms a bidirectional file bridge. Reference data such as room lists goes in as `file` resources, and artifacts such as the timetable come out.